**What does a TypeScript image run when one container serves one session?**

A disposable container spawned for a single Claude Managed Agents (beta) session on self-hosted infrastructure has two jobs: execute the claimed work item, and shut down cleanly enough to upload memory changes when it is told to stop. In TypeScript the second job falls to an `AbortController` that is aborted on SIGINT or SIGTERM. The first falls to `handleItem()` on an `EnvironmentWorker`, which takes its IDs and per-session secret from the forwarded `ANTHROPIC_*` variables. Here `client` is the Anthropic SDK client.

```typescript
const controller = new AbortController();
for (const sig of ["SIGINT", "SIGTERM"]) {
  process.once(sig, () => controller.abort());
}
const worker = new EnvironmentWorker({ client, workdir: "/workspace", signal: controller.signal });
await worker.handleItem();
```